**Naming the OAuth issuer for a managed MCP server**

To tell Claude Desktop which issuer handles sign-in for a managed MCP server (a server that an administrator configures for the organization), look up the `issuer` string in the authorization server's metadata. Copy it character for character and wrap it in a JSON array. A Box server gives `["https://api.box.com"]`, and a Google server gives `["https://accounts.google.com"]`, with no slash at the end. The resulting array belongs in the **Authorization server** field, one of the settings that appear under **Bring your own client**.